**My join on `request_id` returns zero rows**

*We store every Inference hooks frame and I tried matching each tool call frame to its prompt frame by `request_id`. Nothing ever matches. Is our logging broken?*

Your logging is probably fine; the join key is the problem. In Inference hooks, a Claude Enterprise feature in which Anthropic sends requests to your AI security server for allow or deny verdicts, a tool call frame gets a `request_id` of its own. Like the one on the prompt frame, it is opaque, so don't try to decode a relationship from it.

The value the two frames share is `session_id`. Where it is set, it is identical on the prompt frame and the tool call frame. Allow for requests where it isn't set, since those give you no shared session value to match on.